On his first morning setting up an assistant for the shop floor, a systems administrator wants to confirm that it can reach the company's business system without pulling orders or stock figures just to check. In the Claude for Manufacturing plugin, the connection test for Infor M3 is the transaction `MNS150MI_GetUserData_CurrentUser`, which appears in a session as the tool `M3_MNS150MI_GetUserData_CurrentUser`. It returns four things about the signed-in user: `Company`, `Division`, `Facility` and `Warehouse`. It pulls no business data. A reply matters because the plugin counts an ERP connector as live only when its tools exist in the session and return, so a successful call shows him that the M3 link is working.